A single sandboxed command cannot be granted a way around the configured deny list or strict mode in Anthropic Sandbox Runtime (srt). The proxy evaluates a connection in a fixed order: a `network.deniedDomains` match denies, a `network.allowedDomains` match allows, and `network.strictAllowlist` denies, all before a list belonging to one invocation is consulted. Entries added through `registerCommandNetworkLists` come after those steps, so they never override `deniedDomains` and have no effect at all under `strictAllowlist`.